Checking a profile of an acquisition target, a finance controller notices that the underlying data covers four fiscal years while the table shows only three. He asks whether a column was dropped by mistake.

It was not. For the financial summary of the Corp Dev (corporate development) tear sheet, the tear-sheet skill in the S&P Global plugin, part of Anthropic's financial-services repository, tells Claude to pull 4 fiscal years and display 3. The earliest year is used only to compute year-over-year (YoY) growth, which lets the first displayed year carry a growth figure.

Segment revenue follows similar logic with a shorter window. The skill queries revenue by segment for the last 2 fiscal years, because YoY growth needs two years of data. The controller should expect four years of financials and, where segment data exists, two years of it behind the document.